Lucía, a freelance mobile developer, has tracked down her missing `code-style` instructions for Claude Code. They are a personal skill, a folder with a `SKILL.md` file, and the folder now sits inside a timestamped folder under `~/.claude/skills/.trash/`. She wonders whether she has to recreate the skill, and she considers leaving the job until her current contract ends.

Restoring it takes one move. She takes the skill's folder out of the timestamped folder and puts it back into `~/.claude/skills/`:

```bash
mv ~/.claude/skills/.trash/TIMESTAMPED_FOLDER/code-style ~/.claude/skills/
```

Here `TIMESTAMPED_FOLDER` stands for the actual folder name she finds in `.trash`.

Postponing carries a risk, because the move must happen before Claude Code deletes the trashed folder. Lucía runs the command the same day.